**Questions and Answers: Inductive Bio in the Claude Marketplace**

**What is the Inductive Bio plugin?**
It is a Claude marketplace plugin, listed at claude.com/marketplace/plugins/inductive-bio. The listing's tagline presents it as "State-of-the-art ADMET prediction models for drug discovery," where ADMET refers to absorption, distribution, metabolism, excretion, and toxicity.

**Which tools come with it?**
The plugin's MCP (Model Context Protocol) server lists exactly two tools, named `list_available_models` and `predict_properties`.

**What are LogD and pKa, and why do they matter?**
They are the physicochemical properties whose models the server exposes. LogD is a measure of lipophilicity. The pKa value concerns acid/base ionization. Inductive Bio's listing treats the pair as key drivers of two further traits of a molecule, its solubility and its permeability.

**Why bring predictions into a conversation at all?**
The listing's argument is about workflow. It says that when predictions appear directly in conversation, scientists can evaluate compounds, triage ideas, and prioritize which molecules to synthesize, and they can do so "without leaving their existing workflow."

**How do these pieces fit together?**
Consider a scientist who is weighing several compound ideas and cares about solubility and permeability. LogD and pKa are the properties that the listing ties to those traits. With predictions for them appearing in the same conversation, the scientist can sort through the ideas and decide which molecules to synthesize first.